To save time, a developer building a price-comparison agent points it at her everyday Chrome profile. That profile is already signed in to her email and her bank. She also wants Claude to run scripts on shop pages to pull out prices.

The second wish makes the shortcut dangerous. In the browser toolset of the Claude Python and TypeScript SDKs (beta), scripts run through the member `javascript_exec`, which is off by default. Once enabled, it executes with the authority of the page itself. That includes the page's cookies, its storage, and whatever sessions are signed in.

The rule for the profile follows from this: it must not be signed in to any account unless she would be willing to give Claude that account's data and actions. Her email and bank fail that test. She should start the agent from a fresh browser profile and leave her own profile out of it.